Mei's build for an internal plugin-publishing tool broke on several import lines after a routine upgrade. Her TypeScript code is a beta caller of the plugins API and catches specific failures, such as a name that is already in use or a scan that has not finished.

The cause is version 1.21.0 of the Anthropic TypeScript SDK, released on 2026-12-14, which added plugins and plugin marketplaces outside beta. For beta callers, the errors and details types for six cases lost their Beta prefix and moved out of the beta namespace: `plugin_name_taken`, `registration_pending`, `scan_failed`, `scan_pending`, `skill_name_taken` and `unsupported_charset`. Mei drops the prefix from those type names and imports them from outside the beta namespace. She has one more branch to delete: a plugin installation setting's target no longer has an `organization_member` variant.